**Wanting both operator authority and a warm cache**

Two requirements narrow the choice when a constraint appears partway through a Claude conversation. If it has to survive a contrary request from the end user, a `user` turn is too weak, since system instructions outrank user ones in a conflict. If the cached history should keep being read from cache, rewriting the top-level `system` field is too costly, since that changes the start of the hashed prefix. On supported models such as `claude-haiku-5-5` and `claude-opus-5`, one Messages API option meets both needs: a mid-conversation system message, added to `messages` with `role` set to `"system"`.